**My spreadsheet is open, but Claude acts like it isn't there**

*I'm new to this. I've got Claude going in Word on our Team plan and my Excel file open right beside it, yet Claude can't see the workbook. What did I miss?*

Check two things. First, make sure the Claude add-in is activated in Excel itself: Tools, Add-ins on Mac, or Home, Add-ins on Windows. Second, open the add-in's Settings and confirm that "Let Claude work across files" is turned on. That setting enables working across apps, which lets Claude read from one Microsoft 365 app and change another. It defaults to off on Team and Enterprise plans and to on for Pro and Max. The toggle is per-device, so enable it in each add-in you want to coordinate from.